**Can the thinking budget be 500 tokens? Or equal to my max tokens? Pre-4.6 Claude model, Go.**

Neither value is allowed. For Claude models older than 4.6, the Anthropic Go SDK enables thinking with `anthropic.ThinkingConfigParamOfEnabled(N)`, where `N` is the thinking budget in tokens. Two limits apply: `N` must be at least 1024, and it must be less than `MaxTokens`. So 500 is too small, and a budget equal to `MaxTokens` is too large.

```go
// inside anthropic.MessageNewParams:
MaxTokens: 16000,
Thinking:  anthropic.ThinkingConfigParamOfEnabled(4096),
```

Keep this helper to older models. It is deprecated on Opus 4.6 and Sonnet 4.6, and it returns a 400 error on Fable and Mythos 5/5.1/5.2, Opus 4.7+ and Sonnet 5+, which use adaptive thinking.